An entry asking for `speed: "fast"` on a model that has no fast mode gets a 400 error, and so does `fallbacks` sent with a `server-side-fallback` beta other than `server-side-fallback-2026-07-01` or `server-side-fallback-2026-06-01`. A different surprise is a reply written by a model other than the one requested, which can follow a safety classifier refusal. Field errors and unexpected answering models are both recognized troubleshooting cases of server-side fallback, a beta on the Claude API and on Claude Models on Google Cloud (Anthropic managed).